Uploaded files, memory stores, and vaults outlive the Claude Managed Agents (beta) session that you delete. Each of these three kinds of resource needs its own, separate deletion. Files need particular care because their origin decides the outcome: a file that the session produced is deleted with the session, while a file that you uploaded is not.